A customer-support dashboard written in Go pulls the customer's turns out of each stored conversation by comparing every message's role with a constant. After upgrading to v2 of the Claude API's Go SDK, the constant is missing.

The `MessageParamRole` and `BetaMessageParamRole` types were removed along with their constants. `MessageParam` is now a union whose fields `OfUser`, `OfAssistant` and `OfSystem` each point to a message of that role, so the way to identify a message is to see which field is non-nil:

```go
// Before
if message.Role == anthropic.MessageParamRoleUser {
	blocks = message.Content
}

// After
if message.OfUser != nil {
	blocks = message.OfUser.Content
}
```

Where the dashboard only wants a label to display, `message.GetRole()` gives a pointer to the role as a `string`. That pointer is `nil` if none of the fields is set, so it should be checked before dereferencing.